OpenTelemetry API tracing on Claude Platform is built around a telemetry destination that you add. There are two routes for adding one: the Admin API, which is the platform's API for organization management, or the Console. Setup also includes a selection of workspaces. The steps for both routes, and for choosing workspaces, are described at `https://platform.claude.com/docs/en/manage-claude/opentelemetry/api.md`.